# Troubleshooting a Google Cloud identity in Claude Tag: wrong host or refused exchange

A Google Cloud identity connected through Claude Tag's federated agent access can fail at two points that need different checks: choosing a destination, and exchanging Claude's identity token for a Google credential.

## Symptom: HTTP 403, "request blocked: this Google credential only works for requests to Google API hosts"

**Cause.** Claude aimed the Google Cloud credential at a host that Google doesn't serve. Only these hosts receive it:

- `googleapis.com`
- subdomains of `googleapis.com`, such as `storage.googleapis.com`
- subdomains of `clients6.google.com`

**Fix.** Decide whether the target is a Google API. If so, look at the host Claude used. If not, this credential is the wrong tool, and the request needs a different connection.

## Symptom: HTTP 502, `injection failed ("<connection name>")`

**Cause.** Most often the system that was shown the identity token turned down the exchange. For this connection type, that is Google Cloud's token exchange; the same error on other connection types points to AWS refusing `AssumeRoleWithWebIdentity` or an authorization server answering the grant with an error. Claude's reason won't state why, so the explanation has to come from your logs.

**Fix.** In Cloud Audit Logs, find the Security Token Service API entry for the exchange. If the connection names a service account, read the IAM Service Account Credentials API entry as well. Organizations that use VPC Service Controls should also open the Policy Denied audit log. Correct the configuration that the refusal names.

**Caution.** A missing entry doesn't show that Google was never asked, because Google can refuse the exchange without logging it.